**Asking members whether the update arrived**

Whenever an upload of its route-setting plugin hangs, a climbing gym's developer messages the staff to ask if anything looks different. Replies take hours.

The Plugins API on Claude Platform can answer the question with a read. After a Create a version call ends in a `5xx` or no response:

1. List the plugin's versions.
2. Keep those newer than the `latest_version_id` recorded before the upload. With no recorded ID, keep those created since the first attempt.
3. If one is yours, continue with that version.

A version is yours when its `created_by` is an `api_actor` with your key's `api_key_id`. On a shared key, or with an unknown ID, its `release_notes` must also match what you sent. If none qualifies, send the upload again, accepting that two identical versions may result.